**I've been telling people that any cloud where effort works for regular requests also lets you set it on a managed agent. Did I get that wrong?**

Yes, the platforms fall into two groups. Effort, the setting for how many tokens Claude spends on a response, is listed for Managed Agents on four platforms:

- Claude API
- Amazon Bedrock
- Claude Platform on AWS
- Claude Models on Google Cloud (Anthropic managed)

Four others list it for the Messages API alone:

- Amazon Bedrock (bedrock-runtime)
- Claude Models on Google Cloud (Google managed)
- Microsoft Foundry (hosted on Anthropic)
- Microsoft Foundry (hosted on Azure)

Supported models also vary by platform. Where Managed Agents is listed, set `effort` on the agent's model object or in a session's model override.